Streaming, recording or photographing a session marked confidential without authorization counts as unacceptable behavior at Code with Claude 2026. The same applies to smoking or vaping where it is not designated, carrying an open alcohol container outside the designated areas, excessive intoxication and possession of illegal substances. Vandalism or destruction of conference materials, venue property or personal property is covered too, as is any unlawful act or any breach of venue rules or conference staff instructions. Each of these is listed in the Code with Claude Code of Conduct.